**What's the catch with `unrestricted` networking in Claude Managed Agents? It looks like it saves me from maintaining a host list.**

The catch is scope. `unrestricted` gives the entire sandbox full egress, not only the `web_search` and `web_fetch` tools. If you choose it, keep secrets and sensitive files out of that sandbox.

The mode exists for jobs whose sites can't be listed ahead of time. When you do know the sites, use `limited` networking and name them in `allowed_hosts`; the web tools then reach only those hosts, which are also open to the sandbox. Anyone setting up an environment on another person's behalf should offer `unrestricted` along with the egress warning and let that person decide.